**Worked Example: Deleting a Chat File with the Claude Compliance API**

Suppose a developer has the ID of a chat file and intends to delete it. The Claude Compliance API's chat Files resource offers three endpoints: a GET for metadata, a GET ending in `/content` for downloading the file, and a DELETE. This example uses the first and the last.

The developer begins by looking up the metadata:

```
GET /v1/compliance/apps/chats/files/{claude_file_id}
```

Two fields in the reply show where the file is attached. `claude_chat_ids` is an array of strings naming the chats, and `message_ids` is an array of strings naming the chat messages. They are arrays because one file can be referenced by multiple messages and across multiple chats. In this example, `claude_chat_ids` holds two entries and `message_ids` holds three.

Next comes the deletion, on the same path with a different method:

```
DELETE /v1/compliance/apps/chats/files/{claude_file_id}
```

This call permanently deletes the file. It is destructive, and there is no way to undo it.

The reply is a `FileDeleteResponse` object, shown here with a placeholder in place of the file's ID:

```json
{
  "type": "claude_file_deleted",
  "claude_file_id": "<ID of the deleted file>",
  "id": "<ID of the deleted file>"
}
```

The `type` field is optional, and its default is the constant string "claude_file_deleted", which confirms deletion. The ID appears twice, and the developer's code reads it from `claude_file_id`. The `id` field is deprecated and always has the same value.